`isSessionStatusTerminated()` ends a Java stream loop over a Claude Managed Agents session, while `isSessionError()` does not. On termination the loop breaks. On an error it reports the problem and goes on to the next event, since work can stay open after an error. Both checks are methods on events from the Anthropic Java SDK's beta `streamStreaming` call.

```java
if (event.isSessionStatusTerminated()) {
    break;
} else if (event.isSessionError()) {
    System.out.println("\n[Error]"); // no break
}
```